**Help desk questions: a sandbox that won't start in a Claude Desktop SSH session**

In an SSH remote session, Claude Desktop runs Claude Code on the remote host and reports whether the sandbox for shell commands is running there. These answers cover the two status reasons behind **Off · can't start**.

*How do I get the status from a user?*
On Claude Desktop 2.31226.0 or later, ask them to let Claude finish its reply, type `/status` in the message box, and read out the **Sandbox** row of the **Session info** card. The row has a value if your policy includes the sandbox. When it's missing, one more message followed by `/status` after the reply is the next step.

*The message says the sandbox "couldn't start". What happened?*
That is `cannot_start`. The sandbox is switched on but isn't running, for example because a Linux host is missing the sandbox dependencies. Check the host first. Then install the dependencies there and begin a new session.

*The dependencies are already installed. Why the same report?*
Having them doesn't rule out `cannot_start`. One known case is Ubuntu 24.04 with no AppArmor profile for bubblewrap.

*The message says "Claude Code has no sandbox for that operating system". Can I install something?*
This reason is `unsupported`, and it appears on a Windows host, for example. The remedy is a different host, running macOS or Linux.

*The user's message mentions a sandbox `set in Setup`. Is that a different problem?*
It's the same set of messages with different wording. On a device that uses Claude Desktop's local configuration file, they can name the sandbox that way.